**Managed agents**

Managed agents run the agent loop for you on Anthropic's infrastructure. The agent loop is the cycle of sending Claude messages with tools, running any tool that Claude requests, feeding the result back and repeating until Claude stops asking for tools. A developer building directly on the Claude API normally writes and owns that cycle. Managed agents are the option for those who don't want that ownership, and the loop they run is the same one.